**Q: My Electron app embeds Zoom and the happy path works, but I'm nervous about the state logic. What should I review in how it reacts to meeting events?**

The Meeting SDK Electron runbook in the partner-built Zoom plugin, part of Anthropic's knowledge-work-plugins repository, names three things to confirm. First, correlate meeting and session state changes with participant identity and role, so that each change is tied to who it concerns. Second, handle reconnect and waiting-room transitions explicitly. Third, keep callback, promise and event handlers idempotent to avoid duplicate actions. An idempotent handler produces the same result whether it runs once or several times, so a repeated call does not perform the action again.